The audit log for memory in Claude Managed Agents is a detailed record that tracks all changes to memory. It lets a developer tell which agent and which session a given memory came from. Developers also have two ways to act on that history: they can roll back to an earlier version, or they can redact content from history.